Each morning a warehouse team expects an inventory summary from an agent that runs on a timer. The summaries stopped the day after a colleague cleaned up old resources, and the job now shows as paused.

The job is a scheduled deployment in self-hosted Claude Managed Agents, which starts sessions on a schedule. The server pauses a scheduled deployment when something that it uses has been archived or is missing, such as an environment or a vault. A blocked MCP server host leads to the same pause.

The first step is to check the scheduled deployment's runs for the error. The person who created the scheduled deployment then fixes that error and unpauses it. If the developer investigating the missing summaries isn't the creator, the developer needs to pass the problem to whoever is.